**Claude 3 Opus and Claude 3 Sonnet when tool call information was missing**

Claude 3 Opus and Claude 3 Sonnet, two of the older Claude 3 models, differed in how they handled a tool call for which some information was missing. Claude 3 Opus was more likely to ask for clarification. Claude 3 Sonnet was more likely to infer or fill in the missing information on its own. The comparison comes from an evaluation answer in the Claude Cookbook guide "Retrieval augmented generation" (July 2, 2024) and describes tendencies of those two model versions only.